# Worked example: an MCP OAuth credential in a Managed Agents vault

A Rust service needs to keep an MCP OAuth credential in a Managed Agents vault and validate it. In the Anthropic Rust SDK this work happens in the beta namespace, where a vault is the parent object and credentials are nested beneath it.

The vault comes first. `client.beta().vaults().create(VaultCreateParams)` sends `POST /v1/vaults` and returns `BetaManagedAgentsVault`. To look for an existing vault, the service can call `list(VaultListParams)`, which is `GET /v1/vaults` returning `Page<BetaManagedAgentsVault>`, or `retrieve`, a GET on `/v1/vaults/{vault_id}`.

Next is the credential. `client.beta().vaults().credentials().create(CredentialCreateParams)` sends `POST /v1/vaults/{vault_id}/credentials` and returns `BetaManagedAgentsCredential`. A GET on that path is `list(CredentialListParams)`, which returns `Page<BetaManagedAgentsCredential>`.

Validation has a method of its own. With `validate_params` holding a `CredentialMcpOAuthValidateParams`:

```rust
let validation = client
    .beta()
    .vaults()
    .credentials()
    .mcp_oauth_validate(validate_params)
    .await;
```

This sends `POST /v1/vaults/{vault_id}/credentials/{credential_id}/mcp_oauth_validate`, and its return type is `BetaManagedAgentsCredentialValidation`.

When the credential has to change, `update` POSTs to `/v1/vaults/{vault_id}/credentials/{credential_id}` and returns `BetaManagedAgentsCredential`. Editing the vault is `POST /v1/vaults/{vault_id}`. Neither call is a PUT or PATCH, and the `update` methods for session resources, deployments and memory stores also use POST.

Both levels offer `archive` and `delete`. A vault's `archive` calls `POST /v1/vaults/{vault_id}/archive` and returns `BetaManagedAgentsVault`, and its `delete` returns `BetaManagedAgentsDeletedVault`. A credential's `archive` POSTs to the credential path plus `/archive` and returns `BetaManagedAgentsCredential`, and its `delete` returns `BetaManagedAgentsDeletedCredential`.